During a deployment at a fitness studio's booking company, the server returned errors for a short while. Raj, who runs operations, realizes that several online classes ended in that window. He asks whether Zoom's notices about them had only one chance to get through.

According to the webhooks subscriptions reference in the Zoom plugin (partner-built/zoom-plugin in Anthropic's knowledge-work-plugins repository), Zoom retries failed webhooks up to 3 times. A webhook is the real-time notification that Zoom sends to a subscribed endpoint for an event such as `meeting.ended`, and the failures described are those that get 5xx responses, the HTTP status codes for server errors. The limit matters for Raj: retries stop after at most 3. To look into the affected events, he can check the webhook logs in the Zoom Marketplace portal under App → Webhooks → Logs.